A teammate may want to take the entries out of a tracker that Claude built, or put an image, a PDF or a CSV spreadsheet into it. Putting files in is open to members of the organization who are able to edit the artifact. Taking entries out means asking Claude to add a way to save them as a file, such as a button that produces a spreadsheet or a PDF. These are the upload and download abilities of a Claude artifact.